**Q: Here's my situation: she starts the shot wearing sunglasses and takes them off halfway through. I figured Claude, running the QuickDesign skill, would just make an extra image to be safe. Is that what happens?**

No. The QuickDesign skill treats that as a borderline case, since the reference shows glasses on while the action has them coming off mid-shot, and it tells Claude to ask you before spending credit. The question appears in the plan summary. The skill's sample wording is: "Seg 2 needs glasses-off at the close. Source has glasses on. Generate a glasses-off reference image (~24cr) or trust the action line and risk the reference winning?" Here "~24cr" means about 24 credits, and the choice is yours.